**What `Error: Tool 'wait' not found` means**

An error such as `Error: Tool 'wait' not found` in a conversation driven by the beta SDK tool runner is the runner's unknown-tool response. The runner is the Anthropic SDK helper that automates the tool-use loop, and it gives this answer when Claude calls the wait tool. A related limit applies to your tool functions, which have no way to answer "still running" as their result. Both limits concern async tools, the Messages API feature for working during slow tool calls, which requires a loop you write yourself.